**Q: Our client re-sends earlier turns as history on each request. In the Compliance API local session transcript, that history is replaced by a marker saying it was withheld. Why, and did we lose the user's new prompt too?**

The new prompt is not affected. GET `/v1/compliance/apps/sessions/local/{local_session_id}/messages` withholds earlier turns that a request re-sent as history when they cannot be dated against the child organization's data-retention period. It then emits a message with `provenance.type` of `synthetic_marker`, a marker the endpoint generates itself, whose text names the cause. This happens only for organizations with a finite retention period. The request's new user input, meaning what comes after its last assistant turn, is not subject to this withholding.